**Q: What's the main work product of `/ip-legal:fto-triage`?**

The core is a claim-chart first pass. This freedom-to-operate triage skill, in Anthropic's claude-for-legal repository, has Claude pick the patents with the most plausible read on the product, usually the 2–5 with the closest technical mapping, and write one chart per independent claim. A chart has three columns and a row for every element, including the preamble:

| Claim element | Does the product practice this? | Basis |
|---|---|---|
| "A [preamble phrase]" | [yes / no / possibly / depends on construction] | [one sentence — what in the product maps; what doesn't; what's ambiguous] |
| "comprising [element 1]" | [yes / no / possibly] | [mapping or gap] |

The charts are a first look and not a freedom-to-operate opinion.